**Do I have to map our general staff groups to User in Claude for Government so everyone gets a role?**

You don't need any mapping to **User**. As long as your organization has no group-to-role mapping, members keep the roles they have, unless a rule moves them to another organization. After the organization has at least one, each member linked to your directory receives their mapped role, and anyone with no mapped group gets **User** by default. A Primary Owner is the exception to this. That default also explains why your first role mapping on the Group mappings page should be a group holding all your Owners, mapped to **Owner**: an Owner left out can lose access to the admin portal.